**Remote Control and the reply address**

Remote Control determines whether a cross-session message to another of your machines can be answered. When your own Claude Code session is connected to Remote Control before Claude sends, the session on the other machine can reply. When it isn't, the message is one-way: the receiving Claude gets the sender's name but no reply address, so it has no way to answer. Cloud sessions are a separate case, as they can't answer with `SendMessage` even when a reply address is present.